**A Claude apps gateway that won't start after a marketplace change**

If a Claude apps gateway fails to start after plugin marketplace settings for Claude Desktop on 3P were edited, the `installationPreference` of each marketplace entry is one thing to inspect. Per-plugin levels can't be configured there: one value of that field keeps the gateway from starting and has to stay out of its configuration. That value is `"by_plugin"`.